# Decision guide: should you enable "You should know" in Claude Code?

"You should know" is an off-by-default built-in plugin in Claude Code v2.1.287 or later. A tool-less side agent rereads your conversation and posts notes on things you might have missed. Four questions help you decide.

**Can your session use it?** Provided your organization has it available, `/plugin` shows the mod on direct Claude API connections through a claude.ai account or Console API key. LLM gateways, Claude apps gateways and keys from an `apiKeyHelper` rule it out. So does a session that skips fetching the needed feature flags (with `DISABLE_TELEMETRY` set, say) or a first post-install or post-upgrade session still awaiting its flags.

**Is the extra usage acceptable?** Checks go to your session's model in the background and count toward plan limits or API costs. Each carries the conversation with its tool results, then the mod's instructions and your recent notes. The conversation is served from the prompt cache under the terms Claude's next request would get. The instructions, which run to several thousand tokens, and the reply are charged fully each time.

**Do you expect Claude to react unprompted?** The main agent stays unaware of a note until you choose **Learn more**, then **Chat in main session**, and send the quoted text. The other options there are **Understood**, which marks the topic as known, and **Dismiss**, which doesn't.

**What gets stored?** Recent notes and known topics live in a `cc-plugin-you-should-know`-prefixed file in `~/.claude/plugins/store/`. Claude Code deletes it after `cleanupPeriodDays` days without a read or write. You can delete it earlier when no session is running.